**Meeting minutes (illustrative): close read of a coding-agent eval**

*Purpose.* Before comparing prompts for a coding agent on the Claude API, the team read a sample of the eval's cases by hand.

*Item 1: the case nobody passes.* Every prompt variant scored 0% on a report-generation case. The group noted that such a result more often means a broken case than a hard one. On inspection, the grader looked for a particular filename that the prompt never mentioned. The case is under-specified: a required output, filename or format has to be stated. Action: name the file in the prompt.

*Item 2: the recipe.* A refactoring case listed every edit in order. This is the opposite failure, over-specification, because the model has nothing left to decide. Action: describe the goal and remove the steps.

*Item 3: the vague criterion.* One rubric line asked for a "good" change description. The test applied was whether two independent domain experts, shown the same output, would agree on pass or fail. They might not. Action: rewrite the criterion.

*Item 4: the riddle.* A case looked difficult only because of obscure phrasing, so its score measured prompt-deciphering. Action: state the problem plainly and let any difficulty come from the problem.

*Item 5: familiar examples.* Two few-shot examples had been copy-pasted from the golden set (the cases with their expected answers), a common route to label leakage. Action: replace them, then search the prompt, system message, tool descriptions and agent-readable files for expected answers or near-paraphrases.

*Item 6: imported labels.* Some cases came from a public benchmark. Widely used benchmarks routinely carry meaningful label error, and wrong labels cap measurable accuracy. Action: check them like any others.